One thing holding small businesses back from adopting AI, in Lina Ochman's account, is a shortfall in the ability to understand AI and use it well. Ochman, who is Head of U.S. SMB at Anthropic, said the workshops of the Claude SMB Tour, attended by more than 1,000 small business owners and operators, brought this obstacle to her attention. In "What 1,000 small business owners taught us about AI," published September 10, 2026, she calls the ability AI fluency.